An office-relocation agent has two approval problems. Managers answer its pauses with a thumbs-up, and its system prompt contains a sweeping rule about contacting other people, after which desk and badge requests sit unsent overnight.

Both call for more specific wording with Claude Fable 5.2. A reply should spell out the action being approved, in the manner of "Yes, run the migration on the staging database", where someone might have typed "go" or "continue". Approval rules in the system prompt should name the particular actions to double-check.

Broad rules have a measured cost. Anthropic ran simulated tasks with nobody available to approve, and a rule listed "sending messages to people outside this conversation" as needing approval. Claude Fable 5.2 then held back about half of its routine requests to colleagues and other teams. The relocation rule could instead single out steps such as cancelling a lease.